**Someone at a meetup told me Claude's Files API qualifies for HIPAA. True?**

*I didn't have a way to check on the spot, and I'd rather not repeat it if it's wrong.*

It's wrong. The Files API, which lets you upload files to Anthropic's storage and refer to them later by `file_id`, has a HIPAA status of "Not eligible". The status applies to the `/v1/files` endpoint. Anyone who needs HIPAA coverage should treat this feature as not qualifying.

The confusion may come from how widely the feature is offered: it is stable, and it is available on every model. Availability and HIPAA eligibility are separate statuses, though. The Files API is likewise "Not eligible" for zero data retention.